A procurement analyst at a regional logistics firm has been asked to shortlist tools that help the IT team look after its laptops and servers, and the request adds that a product built on Claude would be preferred. One candidate is Tanium Cloud, which is listed in the Claude Marketplace under the category "Endpoint Security and Management" and carries the label "Powered by Claude." An endpoint is a device on an organization's network, such as a laptop or server. The tagline on the Tanium Cloud listing reads "Real-time visibility and control across every endpoint." For her shortlist, the analyst can record three things from that entry: the product is Tanium Cloud, its field is endpoint security and management, and the Claude Marketplace marks it as Powered by Claude.